**Can we list a security contact who only works business hours on our Enterprise Frontier Safeguards application? We were also thinking of using an address at an outside contractor's domain.**

Business-hours coverage won't meet the requirement. The application for Enterprise Frontier Safeguards (EFS), which is in beta and which you submit through Anthropic's Verification Portal, asks for a security contact who can be reached 24/7.

The outside address is a problem too if you apply on Claude Platform. There, the security contact must be on your own email domain. Ask your security team for a suitable contact early, while you gather the legal, finance, cloud and product details for the rest of the application.